On Monday, Sofia, a museum docent, asked an AI assistant for three sources and some exact figures about a regional pottery style. On Tuesday she pasted the identical request into a new chat and received a list that only partly matched. She assumed something had broken.

Claude Academy's lesson on Next Token Prediction identifies the cause as sampling. Generative AI writes each answer word by word from what tends to follow what, and the sampling in that process means the exact same request for specific facts can produce different output in a fresh conversation. The lesson has learners trigger this on purpose: run one specific-facts request twice in separate conversations, then note what stayed consistent and what changed. Sofia can lay her two lists side by side in that way, and verify each source and figure before using it on a tour.